**Q: Does the Sent plugin help with channel setup, like 10DLC registration? I assume it does.**

Yes, according to its listing in the Claude marketplace. Sent is a plugin for sending and managing SMS, WhatsApp, and RCS messages, and the listing names three setup tasks. First, it can be used to register US A2P 10DLC brands and campaigns. The listing specifies US for this registration and mentions both brands and campaigns. Second, it can be used to author WhatsApp templates. Third, it can be used to launch RCS agents. The listing's own wording is "Register US A2P 10DLC brands and campaigns, author WhatsApp templates, launch RCS agents." These capabilities are claims made on the Sent plugin's marketplace page, claude.com/marketplace/plugins/sent.